Every entry in `input_examples`, the optional array of sample inputs on a Claude API tool definition, has to conform to that tool's `input_schema`. An invalid example usually causes the API to respond with a 400 error. That check does not always run, however. In some cases, for instance when the schema contains a `pattern`, the API skips it and the invalid example reaches Claude. Validate each example against the schema yourself before sending the request.